Prompts stay unstored, and so do Claude's outputs, when the Claude API compares two requests to explain a prompt cache miss. One thing is held for a short while: a fingerprint consisting of hashes and token-count estimates, needed for the comparison with the following request. Covered Models are subject to restrictions. These are the terms attached to cache diagnostics, whose eligibility for zero data retention (ZDR) is listed as qualified.